**Q: I'm writing a type for the `message` entries in `usage.iterations` on the Claude beta Messages API. I believe the cache counters there default to 0 instead of being nullable like the top-level ones. Is that so?**

Yes. In a `BetaMessageIterationUsage` entry, `cache_creation_input_tokens` and `cache_read_input_tokens` are numbers with a default of 0, while the fields of the same names on the top-level `BetaUsage` object are "number or null". The entry's full shape is:

```
type: "message"
cache_creation: BetaCacheCreation or null
cache_creation_input_tokens: number   (default 0)
cache_read_input_tokens: number       (default 0)
input_tokens: number
model: Model or null
output_tokens: number
```

Only `cache_creation` and `model` can be null in this entry, which records the token usage of one sampling iteration.